**I've done fee and carry checks for years, and side letters are always the awkward part. How does Anthropic suggest handling recalculation with Claude?**

Anthropic's guide "The AI investment firm" starts with the terms themselves: side-letter and LPA (limited partnership agreement) terms go into a structured table. With that table in place, code recomputes management fees, incentive fees, and carry from the fund documents, and it does so investor by investor. Claude's part comes after the calculation, when it explains any differences between the recomputed amounts and the fund administrator's figures. The guide files this under the use case of recalculating fees, carry, and waterfalls.